**MCP Tunnels: a briefing on the Claude marketplace plugin**

MCP Tunnels is a plugin in the Claude marketplace, listed at claude.com/marketplace/plugins/mcp-tunnels. It connects Claude to a private MCP server, and the connection runs through an Anthropic MCP tunnel. Three parts are therefore involved: Claude at one end, the private MCP server at the other, and the tunnel as the link between them.

The plugin provides a slash command for setting up that link:

```
/create-docker-mcp-tunnel
```

According to the marketplace listing, this command "drives the Docker Compose quickstart end to end." The quickstart is the Docker Compose setup for the tunnel, and the command carries it from start to finish rather than handling a single piece of it.

Four things fall within the quickstart that the command drives:

- certificates
- proxy config
- cloudflared
- a verifiable sample server

Two names are worth keeping apart. MCP Tunnels is the plugin as it appears in the marketplace, while `/create-docker-mcp-tunnel` is the command that the plugin supplies. The word "docker" in the command's name matches the quickstart it drives, which is the Docker Compose one. The marketplace page also carries a "View source" link for the plugin's source and an install count.